# Troubleshooting: replacing a service account fails during `terraform apply`

This entry covers the `anthropic_service_account` resource in the Anthropic Terraform provider. A forced replacement is one that Terraform triggers through `-replace`, `replace_triggered_by` or a tainted resource. It can fail for two separate reasons.

## Symptom 1: the plan was clean, but the provider refused during the apply

**Cause.** The account has `deletion_protection` on, an argument that makes the provider stop with an error instead of destroying or replacing a resource. You do not have to set it for it to apply, because its default value is `true`. Imported accounts and accounts created by an earlier provider build are protected as well, as are resources such as `anthropic_workspace`, `anthropic_federation_rule` and `anthropic_skill`. The plan gave no warning because Terraform never tells the provider that it is forcing a replacement by one of those three routes.

**Side effect to check.** An apply that fails this way can destroy resources that depend on the service account before it halts. Look for missing dependents before you continue.

**Fix.** Turn protection off in one apply, and force the replacement in a later one.

## Symptom 2: creating the new account fails

**Cause.** The resource has `create_before_destroy`, so Terraform creates the replacement while the old account is still unarchived. Two unarchived service accounts cannot have the same name, and the new account is asking for the name that the old one holds.

**Fix.** Change `name` in the same apply that performs the replacement. If the old account is called `ci-runner`, for example, the resource block for that apply could carry this argument:

```hcl
name = "ci-runner-2"
```

The new account then no longer collides with the old one, which Terraform archives afterward.